An alert that fires when a Claude Enterprise member reaches four fifths of their cap has to do its own arithmetic. Fetch the effective limits, divide each member's spend so far in the period by their positive cap, and keep the results at or above the threshold you picked. No request parameter performs this selection, because the Spend Limits API does not filter on the ratio of `period_to_date_spend` to `amount`. The 80 percent figure is only an example, so your organization can choose a different cutoff.